When a task calls for SEC filings, 10-K or 10-Q data, or a company's financials, agents in Anthropic's Research Desk workshop are told not to fetch sec.gov pages by hand. They write Python instead, as a script or through `python -c`, against the preinstalled `edgartools` package. That instruction comes from the `edgartools-sec-data` skill (research-desk/skills/edgartools/SKILL.md in the anthropics/cwc-workshops repository), which covers looking up companies, listing filings, reading XBRL financial statements and pulling parts of a filing such as the Item 1A risk factors from EDGAR.